A volunteer who triages submissions for a plugin marketplace needs two quick answers after each automated review: which plugins were rejected, and whether the review ran at all.

The `scan-plugins` action in anthropics/claude-plugins-community gives her both without digging through its `scanned` output, the JSON array of full verdicts. It has two more outputs. The `failed` output is a JSON array of the names of plugins whose verdict was `passes:false`. The `result` output is one of three values: `pass`, `fail` or `skipped`.

She reads `failed` to get the names that need her attention and checks `result` for the overall outcome. The third value is worth watching, because the action skips the scan as a graceful no-op when neither `anthropic-api-key` nor `anthropic-federation-rule-id` is set, and a skipped scan has not given any plugin the AI review.